**Delegate route and tool route compared: `diagnostics` in the support-desk example**

The support-desk example of anthropics/single-agent-loop-kit has a router that hands work to specialist subagents. In the "as-tool" example run of 2026-10-09, variant v1 changed how the router reaches one of them, `diagnostics`. The table sets the `baseline` variant beside v1.

| Aspect | `baseline` | v1 |
| --- | --- | --- |
| How the router reaches diagnostics | Through `delegate` | Through the new router tool `diagnose_device` in `app/orchestrator.py` |
| `delegate` enum | Includes `diagnostics` | No longer includes `diagnostics` |
| Specialist list in `app/prompts/router.md` | Includes diagnostics | Diagnostics removed |
| `app/prompts/diagnostics.md` | Original prompt | Unchanged |

The new tool requires two parameters, `serial` and `question`. The serial number is handled in two places in v1. The code in `app/orchestrator.py` refuses any call that lacks one. The router's prompt, `app/prompts/router.md`, gained one paragraph that tells the router to call `diagnose_device` and to ask for a serial number when it is missing. The prompt states the expected behavior, and the code enforces the requirement.

Two things are the same on both sides of the comparison. The diagnostics subagent kept its own prompt file exactly as it was, so v1 altered the way the subagent is called and left that file's instructions alone. The older delegate route also survived. It still worked in code after the change, even though `diagnostics` had left the enum, and it stayed intact on the `main` branch.